**Do I need a `transcript_read_server_busy` handler on every Compliance API call, or just some?**

One call needs it: `GET /v1/compliance/apps/sessions/local/{session_id}/messages`, which reads the messages of a local session (a session that runs on a user's machine). That endpoint might return this 429 when you request a page of a very large session. No other Compliance API endpoint produces it, so the remote session endpoints, the Activity Feed and the delete calls can skip that branch. Within the messages endpoint, cover both sort directions, because the error might occur with either `order` value. The code arrives in `error.details.error_code` on a `rate_limit_error` response, and it does not mean that your organization used up a request budget.